**Who heads the effort to give MCP Resources filesystem semantics**

Work on giving Model Context Protocol (MCP) clients one interface for discovering, retrieving and modifying filesystem-shaped resources is headed by people from two organizations. Nordstrom is represented by Ola Hungerford, while Bloomberg supplies two people, Daniel Temesgen and Sambhav Kothari. All three are serving an initial term in the role of Lead, and the body that they lead is the MCP Filesystems Working Group.